Rewording the question three times hasn't helped. A Go book-club bot on `claude-opus-5` loads a chapter excerpt ahead of time, then forwards members' questions, and every attempt about this one excerpt is declined.

The excerpt was staged with `thread.Append(...)`, the method of the SDK thread helper for message threads (beta) that adds messages without sending them. After a response with `stop_reason: "refusal"`, the helper takes back only the messages given to that call. Anything appended, or supplied when the helper was created, stays staged. The next turn is a create request for a new thread, holding the conversation from before the refused turn plus those staged messages, so the excerpt travels again each time.

When a staged message led to the refusal, take `thread.Params`, remove that message, and start a new thread from the result. C# also uses `thread.Append(...)`, PHP uses `$thread->append(...)`, and other SDKs use `thread.append(...)`.